**Customer managed keys > Create key** in the AWS KMS console starts the wizard that makes a key for Claude customer-managed encryption keys (CMEK). Switch to the key's region before clicking it. After configuring the key, enter an alias such as `anthropic-cmek`. Select no key users, and add nothing under **Other AWS accounts**. At **Edit key policy**, click **Edit** and replace the entire policy with the CMEK key policy. The **Review** step ends with **Finish**.